Suppose an application wants Claude Sonnet 5.5 at `low` effort for routine turns and `high` for one hard question in the same conversation. That requires adaptive thinking. Under the `between_tools` thinking type, which skips up-front thinking, the Claude API locks effort for the conversation and answers any mid-conversation change with a 400 error. The field that triggers the error, when its value differs from the current level, is the beta per-message `output_config.effort`.